On Friday evening, a theatre company's box-office script sends Claude a set of prompts for programme notes. The Rust process restarts overnight, and on Saturday nobody knows how to find the job again.

The fix belongs at submission time. With the Message Batches API in the Anthropic Rust SDK, a batch is created by passing a collection of `BatchCreateRequest` values, such as an array, to `create`. The returned batch has an `id`, and that value should be stored, because a batch can take up to 24 hours.

```rust
let batches = client.messages().batches();
let mut batch = batches.create(requests).await?;
println!("Created {}", batch.id); // store it
```

Each element of `requests` carries a `custom_id` and its `BatchCreateRequestParams`. With the batch id saved somewhere that outlives the process, the restarted script can call `batches.retrieve` to check progress and `batches.results` to read the notes.